The principle of least agency means granting an AI agent the narrowest capability that still completes the task. In his CISO guide to agentic AI, Anthropic Deputy CISO Jason Clinton pairs it with Anthropic's four risk questions: the answers give a picture of the risk, and least agency says what to do with it. Anthropic's Zero Trust for AI Agents white paper covers the topic further. Clinton adds that Anthropic's default posture is admin-paced rollout, which means enabling a small group, watching the telemetry, and then expanding access.